The deploy pipeline at a small software firm calls the Claude API with credentials tied to one engineer, and that engineer is leaving next month. The team lead wants the pipeline to have an identity of its own.

A service account fits. It is a non-human member of a Claude Console organization, meant for CI jobs and backend services. It holds an organization role and workspace roles just as a person does, so credentials issued to it don't depend on any employee's account.

The Admin API creates one through the Python SDK (`anthropic>=1.1.0`):

```python
client = anthropic.Anthropic(profile="admin")
service_account = client.beta.organization.service_accounts.create(
    name="ci-deploy",
    description="Deploy pipeline for the research team",
)
```

These endpoints accept only an OAuth token with the `org:admin` scope, obtained with `ant auth login --profile admin --scope org:admin`. An Admin API key is rejected.